# Troubleshooting guide for Skills Cookbook notebooks

The Skills Cookbook in the `anthropics/claude-cookbooks` repository is a set of Jupyter notebooks that generate Excel, PowerPoint and PDF files with Claude's Skills feature. Its Claude Code guide, `skills/CLAUDE.md`, covers the situations below.

**If the notebook has the wrong dependencies**, check the interpreter. A kernel is the Python process that runs a notebook's cells, and the wrong Python interpreter brings the wrong packages. Always choose the kernel of the virtual environment (`venv`). In VSCode, press Cmd+Shift+P, choose "Python: Select Interpreter" and select venv. In Jupyter, open Kernel → Change Kernel and select venv.

**If an edit to `file_utils.py` has no effect**, the running notebook has not picked up the change to this module of Files API helpers. Restart the kernel or reload the module:

```python
import importlib
importlib.reload(file_utils)
```

**If a cell seems frozen**, it may still be building a document, since file creation is slower than a typical API call. The guide's observed times were about 2 minutes for Excel, about 1-2 minutes for simple PowerPoint presentations of 2-3 slides, and about 1-2 minutes for PDF. It described generation as consistent at 1-2 minutes for well-scoped examples.

**If the API returns an error**, the guide gives five checks:

1. Confirm that `anthropic.__version__` is `2.0.0` or later.
2. Verify that beta headers are passed per-request.
3. Ensure that the code_execution tool is included.
4. Examine the response structure with `print(response)`.
5. Look in `response.stop_reason` for error details.